# Messages API and Managed Agents compared: where MCP servers and their credentials live

Claude Platform offers two products that can use Model Context Protocol (MCP) servers, and they put the configuration in different places.

| | Messages API (MCP connector, beta) | Managed Agents |
| --- | --- | --- |
| Where servers are declared | In `mcp_servers`, on each request | On the agent |
| What accompanies the declaration | A matching `mcp_toolset` in `tools` | Each session references a vault |
| How credentials arrive | Optional `authorization_token` in the server entry | From the vault, which keeps secrets out of the agent definition |

In the Messages API, every request that should have MCP tools carries both halves of the configuration. The first half is the MCP server definition, an entry in the `mcp_servers` array with the connection details: the URL and any authentication. The second half is the MCP toolset, an entry in the `tools` array that determines which of the server's tools are enabled and how they are configured.

The toolset half gives four choices. It can turn on every tool the server offers, allowlist particular tools, denylist unwanted ones, or apply custom settings to individual tools.

Authentication belongs to the server half. The connector supports OAuth Bearer tokens, and the token goes in the string field `authorization_token`. That field is optional and is filled in when the MCP server requires it.

With Managed Agents, the server list is part of the agent, while credentials are supplied session by session through the vault reference.